**Getting CRM state where the team already talks**

Sales and customer-success teams that discuss customers in Slack can have the state of their deals and accounts posted in that same channel. A teammate might want a quick answer about one account, a brief before a call, or a pipeline digest that arrives on a weekly schedule. All three come from Claude Tag, which is addressed in Slack as `@Claude` and reads from the CRM connected to the channel. A Go-to-market connection, for example Salesforce, HubSpot or Gong, is required.